A new controller at a blockchain company hears a colleague say that the wallets are "in" Tres Finance but that nothing has been pulled yet. He asks what step is missing between listing a wallet and having its data on the platform.

The missing step is a Commit. In Tres Finance, a Commit pulls on-chain data into the platform for the wallets already onboarded to the org. It does so by running the platform's data-collection pipeline for each wallet. Uploading a wallet registers it in Tres, while the Commit is what makes Tres actually fetch the on-chain state.

In Claude Code, the controller can start one through the `tres-data-collection-commit` skill of the TRES Finance plugin, with a phrase such as "Trigger the commit".